**Caching a whole Claude conversation from Python and seeing the result**

A Python app that wants each turn of a Claude Opus 5.5 chat to reuse the earlier turns from the prompt cache needs one extra argument in its Messages API call, plus one line to inspect the token counts afterward. Here `messages` is the list of user and assistant messages exchanged up to now:

```python
import anthropic

client = anthropic.Anthropic()

response = client.messages.create(
    model="claude-opus-5-5",
    max_tokens=4096,
    cache_control={"type": "ephemeral"},
    system="You are a helpful assistant that remembers our conversation.",
    messages=messages,
)
print(response.usage)
```

The extra argument is the top-level `cache_control`, which enables automatic caching. It must be repeated on each request, since earlier settings aren't remembered.